**`<target>___<tool>`: anatomy of an MCP tool name**

`<target>___<tool>` is the form of MCP tool names in Claude Managed Agents on Amazon Bedrock (beta). The name is assigned by Amazon Bedrock AgentCore Gateway, the service that gives agents their MCP tools.

| Part | Meaning |
| --- | --- |
| `<target>` | What you put behind the gateway, such as an AWS Lambda function or your own MCP server |
| `___` | Three underscores |
| `<tool>` | The name of the target's tool |

For instance, a target named `tickets` with a `search_tickets` tool yields `tickets___search_tickets`.